A game studio's build agent runs on in-house machines and keeps notes about flaky tests. Someone added a tidy-up step that deletes hidden files across the sandbox. Since then, new notes appear on disk but never show up in later sessions.

The tidy-up step removed a file that the worker depends on. In a Claude Managed Agents self-hosted sandbox, every memory store directory under `/mnt/memory/` contains a marker file called `.anthropic-memory-store`. The SDK worker, `EnvironmentWorker` (Python, TypeScript or Go), is responsible for syncing each directory with the store on Anthropic's side. It will not sync a directory whose marker is missing or has been altered.

The fix is to leave the marker alone. The studio should exclude `.anthropic-memory-store` from the cleanup step and from any other script that deletes or rewrites files in those directories.